**Q: Are messages between my Claude Code sessions free since I'm not typing them? Also, can the other session answer back?**

They aren't exempt from usage. Once a cross-session message is delivered, it counts toward usage just as a prompt you typed would.

As for answering, the receiving Claude can generally reply to the sender with `SendMessage`, the same tool Claude uses to send in the first place. There are exceptions. Certain cases involving replies from other machines and cloud sessions don't allow it, and neither do certain cases where messages are refused or the `SendMessage` tool has been removed. If a reply never comes, those exceptions are worth checking.